`ANTHROPIC_GOOGLE_CLOUD_PROJECT` and `ANTHROPIC_GOOGLE_CLOUD_WORKSPACE_ID` are the environment variables that give the SDK client its project ID and workspace ID for Claude Models on Google Cloud (Anthropic managed). Replace the placeholder values with your own:

```bash
export ANTHROPIC_GOOGLE_CLOUD_PROJECT="my-project-id"
export ANTHROPIC_GOOGLE_CLOUD_WORKSPACE_ID="wrkspc_01AbCdEf23GhIj"
```

Run your Python code from the same terminal where you set them.